**Q: I want to test the servers in my Claude Desktop config with the MCP Inspector, but I don't want them added to the Inspector's own list, and I don't want the Claude Desktop file modified. Possible?**

Launch the MCP Inspector against the file with `--config` instead of importing it:

```bash
mcp-inspector --config ~/Library/Application\ Support/Claude/claude_desktop_config.json
```

This opens the other client's config read-only. `--config` guarantees that the file is served as-is and is never written, seeded or migrated. Your catalog, the Inspector's writable server list, isn't touched either. An import through **Add Servers** works differently, because it merges the servers into the active catalog.